Customers of a home appliance brand are asked to save product manuals from the support chat in its iPhone app. The support operations lead keeps hearing mixed reports: the download works for some people and fails for others. She asks the mobile team what to look at.

"File Download Inconsistency" is one of the common issues listed in the virtual-agent iOS troubleshooting guide of the partner-built Zoom plugin, which lives in Anthropic's knowledge-work-plugins repository. The guide states the condition in one line: "Download behavior via WKWebView requires iOS 14.5+ support paths."

WKWebView is the iOS web view through which these downloads pass, and 14.5+ means iOS 14.5 or later. That gives the mobile team two things to check: which iOS version each affected customer is running, and whether the app's download handling uses the iOS 14.5+ support paths.